**The URL has two IDs, so don't I pass both as arguments?**

*The path for one Claude Tag bundle credential contains `{bundle_id}` and `{credential_id}`, so in the Anthropic Go SDK I wrote `Credentials.Get(ctx, bundleID, credentialID, params)`. Is that the right shape?*

No, these methods have a single positional ID. For the beta `Credentials`, `Domains` and `Targets` resources under `client.Beta.Organization.ClaudeTag.Bundles`, `New` and `List` take `bundleID`. The single-item methods (`Get`, `Delete`, and `Update` where it exists) take only `credentialID`, `domainID` or `targetID` plus a params struct, although `{bundle_id}` still appears in their paths.

```go
// listParams: anthropic.BetaOrganizationClaudeTagBundleCredentialListParams
page, err := client.Beta.Organization.ClaudeTag.Bundles.Credentials.List(ctx, bundleID, listParams)

// getParams: anthropic.BetaOrganizationClaudeTagBundleCredentialGetParams
cred, err := client.Beta.Organization.ClaudeTag.Bundles.Credentials.Get(ctx, credentialID, getParams)
```

Since every ID is a `string`, check which one each method expects.